After a teammate leaves, an infrastructure engineer revokes the key that the team's own proxy for Claude used and issues a new one. He lost his copy of a second key and asks whether Anthropic holds it, and whether the revoked one vanishes from Anthropic's records.

For a self-hosted Agent Proxy, the answer is the same for claude.ai/code sessions and for Claude Tag sessions in Slack. Anthropic keeps each Agent Proxy key's label, creator, and dates until the organization is deleted, but it doesn't keep the key itself. It also keeps a record of each revoked key or token, and that record has no set expiry.

Saved credentials follow a similar split. Anthropic copies their details, such as allowed hosts, type, creator, and last use, to its analytics systems. The secret itself isn't copied.